A retry after an error can be what ends a script in Claude Managed Agents (beta). Picture a script in a session with async tools that makes a call, gets an error, and then makes another call. If the first error came from the session having reached its spending cap, the server ends the script once its open calls have results. This two-step sequence is one of the rules at the cap of a session budget.